A freelance-writing platform wants a daily job that confirms its view of restricted or banned users matches Anthropic's, and the developer isn't sure what the job should check first.

This job is the catch-up for organization webhooks, a Claude API beta that sends events about your organization to a URL you register. Every run begins by confirming that the endpoint's `state` is `enabled`. It then checks the resources behind each group of events in use.

For user profiles, list the profiles by enforcement status. When a profile is absent from those lists, it has no open enforcement action. Listing is especially relevant here because delivery of `user_profile.enforcement_action_opened` and `user_profile.enforcement_action_resolved` isn't live: Anthropic doesn't send them, although you can register endpoints for them. If the platform also uses key or storage events, the same run checks those resources.